Extended thinking is a deprecated kind of thinking on the Claude API, and on some models it is the only kind available. Such a model turns down a request for adaptive thinking with a 400 `invalid_request_error`:

```text
adaptive thinking is not supported on this model
```

The lasting fix is a move to a model that has adaptive thinking. Extended thinking keeps the application running on the current model until that move happens.